**Text watermark coverage reported on November 16, 2026**

Anthropic's text watermark, one way that Claude marks AI-generated content, covered output from Claude Opus 4.6, Claude Opus 4.5, Claude Sonnet 4.5, and Claude Haiku 4.5 as of November 16, 2026. Coverage held on supported platforms, which the Claude Help Center article "How Claude marks AI-generated content" lists. One exception applied: when a request to one of these four models gave `temperature`, `top_p`, or `top_k` a non-default value, the resulting text might lack the watermark.